# How the claude-automation-recommender Skill Chooses Hooks

The claude-code-setup plugin, published in the GitHub repository anthropics/claude-plugins-official, contains a skill named claude-automation-recommender. One of the skill's reference files, `references/hooks-patterns.md`, pairs files that can be detected in a codebase with the Claude Code hooks worth recommending for that codebase. The file presents its entries as common patterns. When a project relies on a tool or framework that is not listed, Claude is told to use web search to find suitable hooks.

In the reference's definition, a hook runs a command automatically in response to a Claude Code event. It calls hooks ideal for enforcement and for automation that should happen consistently.

Its recommendations use three hook events:

- **PostToolUse** hooks handle auto-formatting, linting, type checking and running tests after edits.
- **PreToolUse** hooks block edits to sensitive files and to lock files.
- **Notification** hooks raise alerts.

Notification hooks run when Claude Code sends a notification, and a matcher narrows a hook to one notification type. The `permission_prompt` matcher applies when Claude requests permissions. For that case the skill suggests playing a sound, sending a desktop notification or logging the request, so that someone who is multitasking never misses a permission prompt. The `idle_prompt` matcher applies when Claude has been waiting for input for 60+ seconds. Here the suggested hook plays a sound or sends a notification, which tells the user that Claude is ready for input.